# Reading an attach log: four refusals and what each asked for

These entries come from a script that attaches a customer-owned bucket to several workspaces through the Admin API. Customer-owned storage, part of the Enterprise Frontier Safeguards (EFS) beta, keeps Sealed Safety Data in an organization's own cloud account. The script records `error.details.error_code` for every failure.

```text
workspace A  human_review_on_with_external_storage
workspace A  transcripts_storage_required
workspace B  storage_profile_mismatch
workspace C  workspace_policy_violation
```

**Line 1.** The request set only `safeguards_storage` inside `inference_data_privacy`, and Anthropic Human Review was on. The operator added `"human_review": {"type": "disabled"}` to the same request and sent it again.

**Line 2.** The second attempt was told to include `transcripts_storage` too. Like the first code, this one is fixed by an extra setting in the request, and a Create Workspace request can return either of them.

**Line 3.** A bucket and its workspace must share a user profile or both be without one. The error's `message` holds the instructions, which is a reason to log it beside the code.

**Line 4.** The organization's own policy refused the request. One example is a policy that requires Anthropic Human Review. The code is easy to confuse with `approval_required`, which attach and Create Workspace requests return when the organization lacks Anthropic's approval to turn that review off. The first refusal comes from the organization's policy, and the second from a missing Anthropic approval.

**Cleanup.** None was needed. An attach that fails with one of these four codes, or with `approval_required`, `baa_confirmation_required` or `storage_not_attachable`, changes nothing, unless the `message` lists changes that were saved. The operator read each `message` and found no such list.